A freelance translator named Aiko needs a single page with her rates before a trade fair tomorrow. Later she hopes to sell courses, so she has two questions about any website service: how fast can she be live, and will she outgrow it?

The Wix listing in the Claude marketplace speaks to both. It says: "From a landing page to a full online business, Wix gets you online in minutes and helps you grow." On speed, the claim is minutes. On range, it runs from the one-page site Aiko needs now to a full online business. These are the listing's own claims about Wix. The same listing says a site can be created from a prompt, and that selling products and taking payments can be done by asking in the chat.